No backup key yet? Before dumping the database for an upgrade of self-hosted Claude Managed Agents, create a pair of files with the `age` encryption tool. The public one encrypts the dump and belongs in the directory you're working from. The private one is required for every restore, and it must be kept separately from the backups themselves. The private file is `cma-backup.agekey`, the public file is `cma-backup.agepub`, and `age-keygen` makes both:

```bash
age-keygen -o cma-backup.agekey
age-keygen -y cma-backup.agekey > cma-backup.agepub
```